**Why Claude can or can't use a given Microsoft 365 tool**

Whether Claude can act in someone's mail, files, or chats depends first on Microsoft: the permission behind the action needs approval from the tenant, meaning the organization in Microsoft Entra. Without that approval, the tool is unusable. Next come the limits or blocks that a Team or Enterprise organization may place on individual tools in Claude. Where the organization has placed none, the choice passes to each member, unless Anthropic itself limits or blocks the tool. These layers govern every tool in Claude's Microsoft 365 connector.